No token file exists for a bike-rental support agent, because its Python code fetches the identity token on demand. The developer opened a debug container to inspect one and was issued nothing.

Idira Secure Workload Access (SWA) doesn't issue a JWT-SVID, the short-lived token that Workload Identity Federation exchanges for Claude API access, to a debug container or host shell that the node group's policy doesn't match. Use `kubectl exec` in the application container, point `SPIFFE_ENDPOINT_SOCKET` at the SWA Agent socket, then fetch and base64url-decode a token with py-spiffe:

```bash
export SPIFFE_ENDPOINT_SOCKET="unix:///tmp/swa-agent/public/api.sock"
python3 - <<'PY'
import base64, json
from spiffe import JwtSource

with JwtSource() as source:
    svid = source.fetch_svid(audience={"https://api.anthropic.com"})
payload = svid.token.split(".")[1]
claims = json.loads(base64.urlsafe_b64decode(payload + "=" * (-len(payload) % 4)))
print("iss:", claims["iss"])
print("sub:", claims["sub"])
print("aud:", claims["aud"])
print("lifetime (seconds):", claims["exp"] - claims["iat"])
PY
```

On virtual machines and bare metal, run it as the workload's user with `unix:///run/swa-agent/api.sock`. Never paste the token into a web-based decoder; it is a live credential.